**I kicked off a long task in a Claude chat at the office, then walked out and my phone switched to mobile data. Is the task dead?**

Not necessarily. Under the Claude Enterprise IP allowlist, which is in beta, a task that Claude is working on in a chat at the moment a user gets blocked can continue for up to 24 hours.

You lose access to it in the meantime. From an address outside your organization's allowed ranges, you can't open that chat and you can't control it. A phone on mobile data stays blocked until it connects through a listed network.